**`is_error` results: the options open to Claude**

`is_error` flags a `tool_result` block in the Claude API as the report of a failed tool call. In an agent such as the example calendar program on `claude-opus-5-6`, Claude reads two things from that block, the flag and the error text. It can then take one of three paths:

- make the call again with corrected input;
- put a clarifying question to the user;
- explain the limitation it ran into.